**Quizzes and badge in "Building with the Claude API"**

"Building with the Claude API," a Claude Academy course, contains 8 quizzes and closes with a completion badge. Seven quizzes follow individual modules: accessing Claude with the API, prompt evaluation, prompt engineering techniques, tool use with Claude, features of Claude, Model Context Protocol, and agents and workflows. The eighth is the Final Assessment, which comes just before the badge. The quiz on tool use with Claude is quiz 4 of 8 and is listed at 5 minutes.